Asking Claude one health question does not automatically open a person's entire medical history. For a prompt such as "Help me understand my most recent lab results," Claude retrieves just the data required for that answer, and it reaches into the complete record only when the whole record bears on the request. This minimal-data behavior is how Claude works with the HealthEx connector, offered to US users on the Pro, Max, and Ultra plans.